**Getting subagent output into a stream-json run without a flag**

Suppose a harness launches Claude Code with `claude -p --output-format stream-json`, you want subagents' text and thinking blocks in that stream, and the harness gives you no way to add `--forward-subagent-text`. An environment variable produces the same behavior: set `CLAUDE_CODE_FORWARD_SUBAGENT_TEXT` to `1`, on Claude Code v2.1.211 or later. Setting it for a whole process doesn't break nested `claude` calls, because any invocation that isn't non-interactive with stream-json output just ignores it. The flag is stricter and would exit with an error in that situation.